To set what network access a Claude Code cloud session has, which environment variables it receives, or which setup scripts it uses, you configure a cloud environment. The same setting matters for cloud scheduled tasks, a research preview feature previously called routines: a run may not start if its environment can't be found or used, and the task's **Edit** dialog lets you choose another one and save the change.